After splitting a podcast show-notes generator into a summarizing agent and a link-finding agent, its developer updates the project's README. One line describes how the platform handles data, and she wonders whether the per-agent workspaces come with terms of their own.

They share the terms of Claude Managed Agents, the beta product (header `managed-agents-2026-04-01`) whose session threads give each agent its own place to work. Those terms have two parts:

- **HIPAA:** not eligible. This applies to all Managed Agents sub-features, session threads included.
- **Zero data retention (ZDR):** not eligible, with one exception, which is self-hosted Managed Agents under Legacy ZDR.

Both statements apply to three endpoints: `/v1/agents`, `/v1/sessions` and `/v1/environments`. The ZDR exception for self-hosting does not carry over to HIPAA, where no exception exists.